`s3:DeleteObjectVersion` is denied under `slab/` to every person and role, Anthropic's own included, in a customer-owned Amazon S3 bucket for Enterprise Frontier Safeguards (EFS, beta). The denial comes from the bucket policy's `NobodyHardDeletesSlabVersions` statement. As a result, the lifecycle rules alone can permanently delete an object version under `slab/`. That guarantee depends on two things remaining true: versioning is on, and the statement is still in the bucket policy.